**Prebuilt skills and the Skills API on Amazon Bedrock**

Prebuilt skills are not offered in Claude Managed Agents on Amazon Bedrock (beta), and neither is the Skills API. A skill on this platform is a folder. It can sit in the sandbox, which is where the session's tools run. Amazon S3 is a second possible location, under one condition: the sandbox has to be Amazon Bedrock AgentCore Runtime, the service that runs the built-in tools in your AWS account.